# How to Calibrate a Draft with the Brand Voice Examples

In Tribe AI's Brand Voice plugin, the brand-voice-enforcement skill directs Claude to calibrate against a set of before/after examples in five steps. Here the steps are applied to the internal Slack example, which uses a fictional company.

**1. Match the content type to the closest example.** A note to teammates matches the internal Slack message, whose generic version is:

```
Hey team, just a reminder that we should all be using the approved
messaging when talking to prospects. Please refer to the brand
guidelines document for more information.
```

**2. Note which voice attributes are most active for that type.** The Slack example uses Direct (specific changes rather than a vague "please refer to"), Data-driven (concrete differentiators with numbers) and Approachable (a casual, helpful tone suited to Slack).

**3. Apply the tone settings: formality, energy and technical depth.** For Slack, formality is LOW, marked by contractions, short sentences and wording like "tag me". Energy is MEDIUM, informative but not overly enthusiastic. The rewrite names the changes, says where the document is pinned and invites questions:

```
Heads up — we updated the competitive positioning section in the brand
guidelines. Two big changes:

1. Against [Competitor]: lead with implementation speed (3 weeks vs. their 3 months)
2. Against Status Quo: new stat — teams using manual processes lose 23% of pipeline to timing

Updated doc is pinned in #sales-enablement. Questions? Tag me.
```

**4. Check the "We Are Not" boundaries.** The content must not cross them.

**5. Verify terminology compliance.** Preferred terms should be used and prohibited terms absent. The skill's LinkedIn post example illustrates this check: it avoids "revolutionary" and "game-changing", which count as prohibited for that fictional company.

The figures above are illustrative and get replaced with data from the user's actual brand guidelines and context.